Hooks can reach a Windows device through plugins or through Claude Code managed settings, and a hook's command may be written for Bash. In a Claude Desktop on third-party (3P) deployment, a Bash hook command depends on additional software on that device: Git for Windows. Before rollout, review which hooks the Windows fleet has and whether Git for Windows is installed where they are used.